**`claude daemon stop --any` after a launcher fix**

`claude daemon stop --any` is the Claude Code command for restarting the background service, the process that hosts background sessions, once a bad `CLAUDE_CODE_PROCESS_WRAPPER` value has been corrected. First fix the launcher path in the `env` block of Claude Code settings, then run:

```bash
claude daemon stop --any
```

The next dispatch of a session then starts a background service that is wrapped by the launcher.